When a write through the Claude Tag API and a manual edit in claude.ai or Slack touch the same value, the later change wins. How much is exposed to this depends on one mode. If it is off, every Claude Tag setting and Bundle attachment can be replaced by a person. If it is on, only the manual changes that remain allowed can replace what the API set. That mode is Claude Tag read-only mode, and it reduces overwrites without guaranteeing that API-written configuration stays in place. The API is a beta limited to Claude Enterprise organizations.